An application on the Claude API sometimes has to check that a model ID is valid, find out which canonical model ID an alias resolves to, or see what models are available. All three lookups belong to the Models API, which stopped requiring a beta header on December 17, 2024.